**Built-in tool policy**

**Built-in tool policy**, on the Enterprise Admin Console's **Capabilities** page under **Desktop 3P**, holds entries such as `ask` and `allow` for built-in tool calls. In Claude Code in the terminal, version 2.1.339 or later, a call that matches an `ask` entry triggers a question to the developer first. Where nobody can answer, as in `claude -p`, Claude Code refuses the call. Entries marked `allow` do nothing in the terminal.